`strictKnownMarketplaces` and `extraKnownMarketplaces` are two Claude Code settings keys about plugin marketplaces, and they do different jobs. `strictKnownMarketplaces` enforces organizational policy: it belongs in managed settings only, blocks additions that aren't on its allowlist, and can't be overridden because it has the highest precedence. `extraKnownMarketplaces` is a team convenience: it can go in any settings file, registers marketplaces that are missing, and can be overridden by settings of higher precedence.